When you choose the `name` value for a Claude Code marketplace in `marketplace.json`, begin it with a letter or digit and build it only from a-z, A-Z, digits, ".", "_" and "-". An underscore is fine later in the name but not at the start, so `_internal` is invalid while `internal-tools` fits. The restriction exists on this field because its value becomes the half after `@` in a plugin id such as `my-plugin@my-marketplace`, and each half of a plugin id must meet the same rule.